A procurement lead at a media company is asked to buy a data and AI platform for the analytics team, which has chosen Snowflake. The company has already made a commitment to Anthropic, and she wants to know whether it can count toward this purchase.

It can. Snowflake is available through the Claude Marketplace, and an organization that has an existing Anthropic commitment can apply it to buying Snowflake there. The condition is that the commitment already exists, which is true in her case. To begin, she can use the "Request to buy" option on Snowflake's Claude Marketplace listing. The listing also invites buyers to get in touch, saying "Contact our team to find the right path for your organization."